**Setup for our Claude Enterprise MCP tunnel passed the IP allowlist check. We're done with the allowlist now, correct?**

Not quite, because there are two checkpoints. When an organization has a Claude IP allowlist, it applies to setup tokens and to connect tokens alike. Anthropic checks the address once when setup runs and again when a tunnel client connects.

A successful setup therefore shows only that the address used by the `setup` component was allowed at that moment. If `tunnel-client` reaches Anthropic from an egress address that isn't listed, it logs `HTTP 403 Forbidden` when it tries to connect. Ask an Owner or Primary Owner to add the egress address of every cluster, host, or forward proxy involved, so that both checks pass.